# The parameter form `Skill(skill:deploy)`

`Skill(skill:deploy)` is a Claude Code permission rule written in the parameter form, where `skill:` comes before the skill's name. Used as a `deny` rule, it blocks the `deploy` skill whichever of its names Claude calls it by. That coverage includes the skill's alias and its display name.

```text
# Deny rule
Skill(skill:deploy)
```